**What kind of feedback gets a better second draft out of Claude?**

Specific feedback. The Claude Academy course AI Fluency for Scientists (beta) teaches that the next draft improves with how specific your feedback is. In its exercise on a list of five experiments, you first decide on your own which experiment is weakest and why. You then send this in the same chat, filling in the brackets:

```
I have feedback on these experiments. The weakest experiment is this: [the weakest experiment, and what's wrong with it]

Based on this feedback, give me some recommended improvements to all the experiments.
```

The prompt names one concrete problem and asks for recommendations across the whole list.